**If I run the value-creation-plan skill, what files should I expect at the end, and what's in them?**

Two deliverables are specified in the final step of the `value-creation-plan` skill in Anthropic's anthropics/financial-services repository. The first is a Word document or PowerPoint. It contains a one-page executive summary, an EBITDA bridge chart (the walk from current to target EBITDA), lever detail at one page per value creation lever, a 100-day plan timeline, a KPI dashboard, and an accountability matrix showing who owns what. The second is an Excel model backing the EBITDA bridge. The repository's README says that outputs are staged for human sign-off and that the user is responsible for verifying them.